The Zoom plugin's Zoom Phone preflight runbook devotes its third step, "Confirm Integration Surface," to the three ways it lists of integrating with Zoom Phone. For Smart Embed, the iframe/script must be loaded and an approved domain configured. For API/Webhook, the access token must be valid and the webhook endpoint reachable. For URI launch, the endpoint must use a supported scheme and the client must be signed in. The plugin is a partner-built Claude plugin in Anthropic's knowledge-work-plugins repository.